A team running a language-tutoring chat app notices that long lessons freeze every so often. Their server asks Claude to summarize the old messages, and the student stares at a spinner until that summary returns.

Background compaction, often called async compaction, removes that wait. Compaction on Claude Platform means requesting a summary of the conversation, which comes back as a compaction block that stands in for the summarized messages. The ordinary compaction loop stops and waits for that response. The background version takes the request off the conversation's path: the app sends the on-demand compaction request, continues answering the student with the full history, and swaps the block in once it arrives. The feature is in beta on select models, such as Claude Opus 5.6, and requires the beta header `compact-2026-09-04`.